**When does my fetch loop for the Claude Code Analytics API know it's finished?**

It's done when `has_more` comes back `false`. Each response has three top-level fields: `data` (the array of records), `has_more` and `next_page`. Make the first call with `starting_at` and, if you like, a `limit`. While `has_more` is `true`, send the `next_page` value as the `page` parameter. In Python with `requests` and an Admin API key:

```python
import os, requests

url = "https://api.anthropic.com/v1/organizations/usage_report/claude_code"
headers = {
    "anthropic-version": "2026-10-21",
    "x-api-key": os.environ["ANTHROPIC_ADMIN_KEY"],
}
params = {"starting_at": "2025-09-08", "limit": 1000}
records = []
while True:
    body = requests.get(url, headers=headers, params=params).json()
    records += body["data"]
    if not body["has_more"]:
        break
    params["page"] = body["next_page"]
```

A final page shows `"has_more": false` and `"next_page": null`.